# Recipe: one question, one answer, in Python and TypeScript

**Makes:** a single-turn response from Claude Opus 5.6 over the Messages API, the interface that gives direct access to Claude models.

**Ingredients:** an Anthropic client SDK. Python and TypeScript are shown here; C#, Go, Java, PHP and Ruby have SDKs as well, and the Rust SDK is in beta.

**Step 1: install.** Run `pip install anthropic` for Python or `npm install @anthropic-ai/sdk` for TypeScript.

**Step 2: build a client and call it.** Neither constructor needs arguments.

```python
import anthropic

client = anthropic.Anthropic()
message = client.messages.create(
    model="claude-opus-5-6",
    max_tokens=1024,
    messages=[{"role": "user", "content": "Explain what a checksum is."}],
)
print(message.content)
```

```typescript
import Anthropic from "@anthropic-ai/sdk";

const client = new Anthropic();
const message = await client.messages.create({
  model: "claude-opus-5-6",
  max_tokens: 1024,
  messages: [{ role: "user", content: "Explain what a checksum is." }]
});
console.log(message.content);
```

**Step 3: read the reply.** Both versions find it in `message.content`. The TypeScript call has to be awaited, while this Python call returns the message directly.

**What comes in the box.** Streaming, retries and error handling are built into Anthropic's client SDKs.

**What you supply.** The Messages API suits single-turn responses and low-level control, and it leaves three things to the developer. If the script grows into a chat, you manage the conversation history. If it gains tools, you write the tool loop. If it needs a sandbox, you bring one. For a one-shot question like this one, none of that work has come up yet.